**When starts fail across all of your scheduled tasks**

A start can fail even though the individual task is below its own cap of 30 per hour, because Claude Code also counts at the account level. Two such counts exist for cloud scheduled tasks, a research preview feature, and each allows 100 per hour. One covers API fires. The other covers **Run now** together with setting a one-off task to run again. Once a count is exhausted, attempts fail until it resets, and overage isn't offered.